**Case study: three kinds of text in a recipe-scaling app on Claude Sonnet 5.6**

A kitchen app uses the Claude Messages API to scale ingredient amounts. Its first design delivered all supporting text through mid-conversation system messages, which are `role: "system"` entries inside `messages`. Each kind of text needed a different answer.

*House style.* "Use metric units" applies from the opening turn. The developers had made it the first entry in `messages`, a position closed to any system message carrying `text`, `tool_addition` or `tool_removal` blocks. It moved to the top-level `system` field.

*The conversion table.* The app appended its own table directly after questions like "What is 340 g times 2.5? Number only." That placement is structurally valid: the message directly followed a `user` turn and ended the array. (Following an `assistant` turn that ends in a server tool result is also valid, as is preceding an `assistant` turn.) Validity was not enough. On Claude Sonnet 5.6, a system message with instructions or reference text right after a question seeking only a calculation's result can lead to a wrong answer. The table now leads the same user message:

```json
{"role": "user", "content": "Table: 1 batch uses 340 g flour.\n\nHow much flour for 2.5 batches? Number only."}
```

*Scraped recipes.* Pages pulled from cooking sites had also gone into system messages. Claude Sonnet 5.6, like the other supported models, takes system content as operator instructions and follows it, so a stranger's web page was receiving operator-level authority. Web content, raw tool output and retrieved documents never go directly into a system message, and the recipes now stay in `tool_result` blocks.